**Two routes to an `org:admin` token**

Running `ant auth login --scope org:admin` yields an OAuth access token with the `org:admin` scope, and a workload identity federation rule can supply such a token as well. A token from either route satisfies the Claude API's beta endpoint for retrieving a service account, an organization's named non-human identity, by ID. That endpoint, which turns away Admin API keys, is Get Service Account at `GET /v1/organizations/service_accounts/{service_account_id}`.